**The Docs template for Claude artifacts**

Docs is one of the templates, or starting points, that users select when creating an artifact in Claude. It starts a doc that the user's team reads, comments on, and edits in place while Claude keeps it current. Admins on Team and Enterprise plans turn Docs on or off under Templates in Organization settings > Artifacts.